The creator filter for listing scheduled deployments (agents run at set times) on a self-hosted Claude Managed Agents server is the `created_by_ids[]` query parameter. Its value is a subject, the identifier taken from a person's `sub` claim or from the claim chosen with `subject_claim`, and it must be percent-encoded. The request also needs two betas:

```
managed-agents-2026-04-01
self-hosted-2026-12-01
```

Leave either one out and the server returns every person's deployments.